Two connected portfolio platforms, say Addepar and Orion, may both be able to supply one household's holdings and performance. Claude is not to guess between them, merge their data or search the second one before the advisor has chosen. Instead it announces its next step, identifies the household through a single household or entity search in one platform, and asks once which is the book of record. The rest of the review draws solely on that platform. The portfolio-rebalance-review skill in Anthropic's Claude for Financial Advisors plugin names this fixed sequence the Ask-Once, Then Route Convention.